`gateway` is a name with two meanings in the Helm chart for a Claude Enterprise MCP tunnel. It refers to the pods that the chart deploys, and it also refers to the proxy that runs inside them. Every one of those pods holds two components, the tunnel client and the proxy. The name shows up in `values.yaml` keys such as `gateway.config.routes`, `gateway.replicaCount` and `gateway.image`.